**How to set up Claude before requesting a sales proposal deck**

These steps prepare Claude to build a client proposal presentation from your own files and brand assets.

1. **Enable the Google Drive integration.** This connection lets Claude search your Drive and pull content from what it finds. For a proposal, the useful files are discovery call notes, the client's RFP (request for proposal), any competitive analysis your team wrote, and past proposals.

2. **Upload your company logo.** Claude extracts the brand colors from the image and uses them to keep the slides consistent with your visual identity.

3. **Share a past deck if you have one with the right look.** A previous presentation, such as a PPTX file from an earlier proposal, serves as a style reference. Showing Claude the style works better than describing it in words.

4. **Optionally adjust the effort level.** For a complex, multi-step task like this one, you can raise the effort level in the model menu. If your model has a thinking toggle, turning it on is the alternative. Either choice lets Claude consider sophisticated layouts and the narrative structure that runs through the slides.

5. **Tell Claude which files to fetch.** With Drive connected, your prompt can name a phrase to look for in document titles, such as the client's name, and can request other files as well:

```
Search my Google Drive for documents with "Midwest Regional"
in the title. There should be discovery call notes, their RFP,
and a competitive analysis we did. Also pull our standard
pricing sheet.
```

Claude runs the search, gathers the relevant information from the matching documents and the pricing sheet, and synthesizes it into the proposal deck.